If an MCP (Model Context Protocol) server runs on a device on your local network and its OAuth token endpoint is a plain `http://` address, signing in from Claude Code fails. Credentials go only to HTTPS token endpoints, with four exceptions for local addresses: `localhost`, `*.localhost`, `127.0.0.1`, and `::1`. Compatibility mode, enabled by `MCP_SDK_GENERATION=v1`, lifts the restriction, but your credentials can then cross the network unencrypted. The rule is part of the v2 client runtime, which Claude Code v2.1.323 or later uses for all MCP connections.